**Which environment network modes actually constrain the web tools in Claude Managed Agents?**

Only one does: a cloud environment whose networking is `limited`. In Claude Managed Agents (beta header `managed-agents-2026-04-01`), `web_search` and `web_fetch` execute on Anthropic's servers rather than in the sandbox. A `limited` cloud environment nonetheless applies its `allowed_hosts` list to both tools. With `unrestricted` networking, or in a self-hosted environment, the environment places no limit on them. Whatever the environment does, the per-tool lists (`allowed_domains` or `blocked_domains` on the agent toolset's `web_search` and `web_fetch` entries) restrict the tools further, so set those lists on the agent when its environment imposes no limit.